"Do we have to receive the whole spreadsheet to see how it's tagged?" asks a developer at a grain cooperative who is wiring up upload screening for staff using Claude. The plan was to switch on full file delivery just to read that tag.

That isn't needed. In the beta file checks of Inference hooks (Claude Enterprise only), Anthropic itself reads Microsoft Purview Information Protection labels and reports the result in the file frame, the message sent to the organization's AI security server about an upload. It reads labels from Word, Excel, PowerPoint and PDF files, taking them from the file's own bytes, and it does so whether **Send file content** is on or off. The cooperative can leave that switch off and read `file.sensitivity_labels.type`. For other kinds of file, such as images or text files, the answer is `not_applicable`.